`### Approved normalizations` is a table in the Claude for Manufacturing plant profile template, holding one row per rule under the columns Rule, Source spelling, Matches, Approved by and Date. The sample shows two rule types, "format drift" and "leading zeros"; the approver and dates are made-up examples.

```markdown
### Approved normalizations

| Rule | Source spelling | Matches | Approved by | Date |
|---|---|---|---|---|
| format drift | `4471B` | `PN-4471-B` | J. Okafor | 2026-10-13 |
| leading zeros | `451` | `00451` | J. Okafor | 2026-10-13 |
```